**`CLAUDE_CODE_GIT_BASH_PATH`**

`CLAUDE_CODE_GIT_BASH_PATH` is a Windows-only environment variable that tells Claude Code where the Git Bash executable, `bash.exe`, is located. Use it when Git Bash is installed but missing from your PATH. From v2.1.219 on, Claude Code validates the value: if the path doesn't exist, or the file isn't named `bash.exe`, `sh.exe`, `bash` or `sh`, it ignores the variable and auto-detects Git Bash as if nothing were set. It also logs a warning, which `--debug` makes visible. Replace the placeholder path with your own:

```powershell
$env:CLAUDE_CODE_GIT_BASH_PATH = "C:\path\to\bash.exe"
claude
```